**Q: My TypeScript Agent SDK app highlights pull request activity by checking for `subkind === "external-event"`. Will that catch all of it?**

It won't. PR activity can arrive as a task notification with `external-event` or with no `subkind`, so a filter on that value alone can miss some of it.

On an origin of `kind: "task-notification"`, the `external-event` subkind marks a notification that reports an event outside the session. Such a notification can quote a third party, so its text may include someone else's words. The value requires Claude Code v2.1.330 or later. Because the SDK version tracks the bundled Claude Code version, you need the SDK release with the same patch number or later.